A custom skill for Claude can carry more than the instructions in its `SKILL.md` file, and each kind of extra material has a folder beside that file. If the material is a template, an image, a lookup table, or a schema, it is placed in `assets/`. Code that can be executed has its home in `scripts/`. Extra documentation, which Claude reads only when it needs it, is stored in `references/`. A slide outline would thus be saved as `assets/slide-template.md`, and a contrast checker as `scripts/check_contrast.py`.